While building a slide-deck generator on the Skills API, a developer asks for that category's limits and gets nothing back. They spend an hour suspecting their credentials.

```python
client = anthropic.Anthropic()

for entry in client.organization.rate_limits.list(group_type="skills"):
    print(entry.group.type)  # never runs
```

This Python call to Claude Platform's Rate Limits API is working as designed. `skills` is a valid value of the `group_type` filter, and so are `files` and `token_count`, but all three return an empty `data` list. Neither the organization list endpoint nor the workspace list endpoint returns the limits for the Skills API, the Files API, or the Token Counting API.

The empty list means that those limits aren't reported here, so the app shouldn't read it as "unlimited." The remaining filter values are `model_group`, `batch`, and `web_search`. As with every Rate Limits API call, Admin API credentials are required.